An internal tools developer is writing a mod, a kind of Claude Code plugin, that lists her team's open tasks. She wants it to alert people when a task finishes. She also wants each row to be clickable as a whole, with a small label and a faint detail inside.

Claude Code 2.1.295 added a feature for each wish. For the alert, mods gained `$.ui.notify`. It raises a native notification through the user's own notification setting, and it says which channel sent it.

For the rows, a mod's `Button` gained children, which can be strings and `Text`. A row of a list can therefore be one pressable element with a chip or a dim detail inside it. She builds each task row as a single `Button` with those children.